**If I give several agents the same job at once, do I always have to merge what they produce?**

No. Anthropic's "Building Effective AI Agents" guide calls this setup the concurrent orchestration pattern, or parallel workflow: multiple agents run simultaneously on the same task, and each contributes independent analysis from its own perspective or specialization. The guide likens it to the fan-out/fan-in cloud design pattern and notes that results are often aggregated but are not required to be. A merge step at the end is common, then, but the pattern still applies when each agent's output is left to stand separately.